A document that reaches a client or a court before the student has read it critically counts as a failure, however it was generated. Law school clinic students learn this standard as part of a habit of treating each plugin output as a place to begin, which they must still read and judge for themselves. The lesson is taught in the verification habits segment of `/ramp`, the student onboarding skill of the legal-clinic plugin in Anthropic's claude-for-legal repository.